Under "Content Quality", the checklist in plugin-dev's skill-development skill asks that a Claude Code plugin skill's SKILL.md body use imperative/infinitive form and stay focused and lean: 1,500-2,000 words is ideal and under 5,000 is the maximum. Detailed content should move to `references/`, examples should be complete and working, and scripts should be executable and documented. The same skill's best-practices summary warns against putting everything in SKILL.md, meaning more than 3,000 words without `references/`.